**How to set a pace goal for a Claude Enterprise rollout**

A pace goal tells you, month by month, whether a rollout is on the way to its objective. In Claude Academy's course on deploying Claude Enterprise, it belongs to Visibility, the last of five rollout decisions, which covers both a record of what happened and a reading of whether the objective is being met. You can set the goal before members have access to Claude. There may be nothing to measure yet, but you can decide what you will measure.

1. **Start from your rollout objective,** including what success looks like and any constraints.
2. **State which groups should be active by when.** Define what breadth (how many members use Claude) and depth (how much they rely on it) count as on track and what counts as behind.
3. **Tie the goal to a signal you will be able to read.** "Every granted group returning weekly within eight weeks" is a pace. "Good adoption soon" is a wish.
4. **Choose your group-level view.** Either use the Analytics API by group, or join the spend CSV to your group mapping.
5. **Pick the one group you most expect to lag.** Decide now what a flat number there would prompt you to do first.
6. **Bring the result to your stakeholders as a draft.** Finalize the checkpoints with them rather than alone, because unit leaders own what their teams can absorb.
7. **Return once members are in and the dashboard has signal,** and read the numbers against the goal.